Limiting an admin script to a single workspace can't be achieved by tying its OAuth token to that workspace. Across the Admin API endpoints of Claude Platform, an `org:admin` token reaches beyond whichever workspace it is bound to. The exception is organization webhooks: at `/v1/organizations/webhooks`, the token works if it is bound to the Default Workspace or to no workspace, and fails with any other binding. An Admin API key also works for those webhook calls.